The `cold-start-interview` skill in Anthropic's product-legal plugin (anthropics/claude-for-legal) has a path for practices outside its standard settings, such as international arbitration, public international law, amicus-only work, academic consulting, a pro bono panel, tribal court, military justice or maritime. Claude is told to build the practice profile from the user's free-form description and to flag which template fields were filled, which were adapted, and which were left empty because they don't apply. The skill's stated reasoning is that a forced-fit profile is worse than a sparse one built from what is actually true.